After deploying infrastructure by hand, a cloud architect watches her agent's container start, log its first startup step, and then go completely quiet. She is running Anthropic's archived Long-Horizon Coding Agent Demo (riv2025-long-horizon-coding-agent-demo), built for AWS re:Invent 2025, which defines its infrastructure with AWS CDK.

The onboarding guide matches this symptom to a wrong role name. The container execution role is `claude-code-agentcore-role`, and the CDK value `agentCoreRoleName` must match exactly. With the wrong value, IAM policies attach to the auto-created `AmazonBedrockAgentCoreSDKRuntime-*` role instead. The container starts but crashes silently because it cannot access Secrets Manager, SSM or CloudWatch, leaving zero log entries after the initial handler init. The guide says to always deploy through the Makefile target, which passes the correct defaults:

```bash
make deploy-infra
```